**Railway: an overview of the cloud platform**

Railway is a cloud provider for developers. It appears in the Claude Marketplace on claude.com among agents and products, where it carries the label "Agentic Cloud Infrastructure | Powered by Claude". According to that listing, developers use Railway to ship apps, databases and agents to production in minutes.

The company calls itself "the all-in-one intelligent cloud provider for developers" and describes a division of labor between itself and its users. The developer supplies the starting point, either by bringing code or by picking a template. Railway then builds, deploys, networks and scales the result on infrastructure that Railway runs itself. In the company's words, "Railway focuses on the infrastructure, so you can focus on building."

A deployment can begin from four kinds of starting point:

1. GitHub
2. A local directory
3. A Docker image
4. A one-click template

Deployments come with automatic TLS, the protocol that encrypts network connections.

Railway hosts data services as well as application code, a combination that it calls running the full stack. The databases and data stores it names are Postgres, MySQL, Redis and MongoDB. For storage, it offers volumes and S3-compatible buckets. All of these sit alongside a developer's own services on private networking. An application that needs a Postgres database and a Redis instance, for example, can have both running on Railway next to the service that uses them.